Each entry in `items`, the list returned by the `anthropic_beta_environments` data source in the Anthropic Terraform provider, describes one environment through nine read-only attributes. They are `id`, `name`, `description`, `metadata`, `scope`, `config`, `created_at`, `updated_at` and `archived_at`. Of these, `config` is a nested set of attributes and `metadata` is a Map of String, while the other seven are strings.